Three questions help when you describe a finish line for Claude Code. What single measurable result marks the end: an empty queue, a file count, a build exit code, a test result? How should Claude prove it, for instance "`git status` is clean" or "`npm test` exits 0"? What has to stay untouched along the way, as in "no other test file is modified"? The answers give the end state, stated check and constraints that an effective `/goal` condition usually contains.